**Download File (Claude API)**

Download File is the Claude API endpoint at `GET /v1/files/{file_id}/content`. A request to it returns the content of the file whose ID appears in the path. The endpoint has one important limit: it serves only files that a tool generated, with the code execution tool as one example. A file that is marked `downloadable: false` cannot be retrieved this way, and the request fails with HTTP status 400 and the error code `file_not_downloadable`.